The `container` parameter in the Claude Messages API accepts up to 20 Agent Skills for each request. Agent Skills are organized folders of instructions, scripts, and resources that extend Claude's capabilities, and each one included in a request takes one entry in the `skills` list inside `container`. That list can therefore hold at most 20 entries.